A team behind a restaurant booking bot wrote a truncation check: when output is cut off, look at whether the final content block is a tool call, and retry if so. After they switched to strict tools, some bookings were silently lost because the check never fired.

With strict tools in the Claude Messages API, a response that stops with `stop_reason: "max_tokens"` (the request's output limit was reached) can leave out the cut-off tool call entirely. There may be no trailing `tool_use` block to find, so testing the last block misses the case. Retry with a higher limit after any `max_tokens` stop. In Python, where `tools` holds the strict tool definitions:

```python
if response.stop_reason == "max_tokens":
    response = client.messages.create(
        model="claude-opus-5-6",
        max_tokens=4096,
        messages=messages,
        tools=tools,
    )
```

A request that enables Resumable Messages (beta) handles `max_tokens` by that feature's steps instead.